Buyers at a furniture importer say the supplier-comparison plugin's skills are unavailable. The developer inspects every field of the stored version, hunting for a flag that explains it.

One possible cause has no flag. No field in Claude Platform's Plugins API shows whether a stored upload finished registering its skills with claude.ai. A `registration_pending` error signals the problem, but uploads that failed in other ways can leave registration incomplete too. Rule out the version's content scan and the plugin's installation settings first. The repair then depends on whether the plugin is pinned to a chosen version:

- **Not pinned:** Follow the `registration_pending` steps, starting with uploading the same files again.
- **Pinned:** Upload the files as a new version, then set `served_version_id` to it. While pinned, neither an upload alone nor setting the version already served registers anything.